**Just started with Claude Managed Agents. Is the session history protected by the same key as the agent's setup?**

Yes. When a customer-managed encryption key (CMEK) is in use on Claude Platform, it encrypts Claude Managed Agents (beta) sessions and their events, along with agent configurations, environments, and webhooks. Setup and run history are therefore on the same side. One piece of Managed Agents data is on the other side: vault credential values, such as OAuth tokens and client secrets, are encrypted with Anthropic's key. Those values are write-only and never come back in API responses, and the feature that stores them stays available under CMEK.